**Briefing: the claims in the Token Efficiency Audit listing**

The Claude marketplace listing for the Token Efficiency Audit plugin makes claims at two levels, one about the plugin as a whole and one about a single component.

**About the whole plugin.** The listing calls Token Efficiency Audit a SOSA Level 3 plugin. It ties the plugin to a pillar named Orchestrated and says that it enforces that pillar's efficiency requirements, which it labels O6. The terms SOSA, Orchestrated and O6 are used there without further explanation. As for scope, the plugin is said to audit and optimize the use of tokens (the pieces of text that a model processes) across MCP connectors, plugins, scheduled tasks and skills. MCP is short for Model Context Protocol.

**About the audit component.** The entry for `token-efficiency-audit` begins: "Run a comprehensive token-efficiency audit on Claude usage patterns". It then lists what the audit looks for. Waste in input and output tokens comes first. Inefficiency in the context window, the span of text available to the model at once, comes second. The third item is a low cache-hit rate, meaning that cached content is seldom reused. The entry adds that the audit surfaces standard optimization patterns and gives their number as 11.

**Numbers and codes to keep apart.** The 3 is the SOSA level, O6 identifies the Orchestrated pillar's efficiency requirements, and 11 is the count of standard optimization patterns.